Advolve is the marketing example in Anthropic's guide "Building effective AI agents." The company uses Claude to orchestrate its entire digital customer acquisition process. According to the guide, that means managing millions of ads simultaneously across platforms, with real-time data validation and dynamic budget allocation. The guide labels the case "Automated multi-platform advertising at scale."